The MCP Enterprise Interest Group passes extension-related needs from enterprise users of the Model Context Protocol to the Extensions WG (Working Group). It bundles requirements for extensions and provides them as input, with one exception: authorization is not part of this bundle. Enterprise auth requirements go to the Authorization Interest Group instead.